Each month, Tomás in finance messages team leads to ask roughly how much they used Claude in Slack, then splits the cost in a spreadsheet based on their guesses. The numbers never feel solid, and he can't say what sort of work the money paid for.

Claude Tag, Anthropic's product for running Claude inside Slack channels, has an analytics page built for this question. It is at https://claude.ai/analytics/claude-tag and reports spend in two ways: by channel and by kind of work. The channel breakdown can replace the guesses wherever a team works in its own channel, and the kind-of-work breakdown shows what the spend went toward. Tomás should not expect it to explain a figure message by message, since the analytics page does not show the individual messages people send Claude.